**We archived a service account last week and I wanted to look up which workspaces it used to be in. The list came back empty. Did I send the request wrong?**

An empty list is the expected result here. List Workspaces For Service Account (`GET /v1/organizations/service_accounts/{service_account_id}/workspaces`), in the Claude API's beta organization endpoints, returns memberships only while the service account is active. For an archived account, a request without a `page` cursor yields an empty list. A request that does include a `page` cursor behaves differently: archiving the account makes the cursor stop matching, and a cursor with no matching active membership produces a 400 invalid-request error.